**Anthropic Java SDK 2.25.0 and 2.37.0: model deprecations**

Versions 2.25.0 and 2.37.0 of the Anthropic Java SDK each marked models as deprecated. Version 2.25.0, released on 2026-04-14, applied the deprecation mark to Sonnet and Opus 4. Version 2.37.0, released on 2026-06-05, did the same for Claude Opus 4.1.